**Q: If a review obviously breaks the rules, Claude will assure me it's coming down once we report it, right? I'm using Anthropic's Small Business plugin.**

No. The plugin's review-reputation skill tells Claude never to say a review will be removed, because the platform hosting the review makes that decision. The skill has Claude explain three things to the owner. One is what the platform's bar for removal actually is. Another is that most removal requests are declined. The third is that a calm public reply usually does more good than a removal fight. A request can still be worth making when a review clearly breaks the platform's rules, but it comes with no promised outcome.